**Limiting a response-checking hook to one MCP server**

Suppose several MCP servers ask a Claude Code user for input through elicitations, and only the answers bound for one of them need checking. To narrow the hook, put that server's name in the `matcher` of an `ElicitationResult` entry in the settings file, since this event matches on the name of the MCP server. For a server called `my-mcp-server`, the entry carries this line:

```json
"matcher": "my-mcp-server"
```